**Do MCP calls and custom tool calls each need their own approval event? I was about to write three confirm functions for my Claude Managed Agents client in Rust.**

One function is enough. `BetaManagedAgentsEventParams::user_tool_confirmation(id, decision)` answers a paused `AgentToolUse`, `AgentMcpToolUse` or `AgentCustomToolUse` call alike in the Managed Agents beta. Pass the call's `id`, and a decision of `BetaManagedAgentsUserToolConfirmationResult::Allow` or `::Deny`.

```rust
use anthropic::types::beta::sessions::events::{
    BetaManagedAgentsEventParams as UserEvent,
    BetaManagedAgentsUserToolConfirmationResult as Decision, EventSendParams,
};

let events = client.beta().sessions().events();
let send = |event: UserEvent| {
    events.send(EventSendParams::builder().session_id(&session.id).events([event]).build())
};
let confirm = |id: &str, allowed: bool| {
    let decision = if allowed { Decision::Allow } else { Decision::Deny };
    send(UserEvent::user_tool_confirmation(id, decision))
};
```

Call it as `confirm(&call.id, allowed).await?`. Take `allowed` from a person or your own rule, and deny when nobody is watching the run.